`best_variant`, an optional string under `summary` in a hillclimb/v2 `state.json`, names the winning variant of an eval by its id. A variant is one version under comparison, listed in the required `variants` array. Without `best_variant`, the report assumes the final entry of that array won. The opening entry has a role of its own: it is treated as the baseline.

```json
{
  "variants": [{ "id": "baseline" }, { "id": "v1" }, { "id": "v2" }],
  "summary": { "best_variant": "v1" }
}
```

Here `v1` is the winner; dropping `best_variant` would make it `v2`.